**`worktreePath` and `worktreeBranch`**

`worktreePath` is an optional field on the `"completed"` variant of `AgentOutput`, the `Agent` tool's result in the TypeScript Agent SDK. It tells you where to find the subagent's isolated worktree if Claude Code kept that worktree. Its companion, `worktreeBranch`, gives the worktree's branch and is present when Claude Code created the worktree with git. The published type omitted both fields before v2.1.207.

```typescript
worktreePath?: string;
worktreeBranch?: string;
```